# Design note: keys for storing artifact activities from the Compliance API

An application that stores records from the Claude Compliance API feed (`GET /v1/compliance/activities`) has to pick a key for each activity type. Four artifact-related types split into two groups.

**Keyed by folder.** `claude_artifact_folder_created` and `claude_artifact_folder_moved` both identify their subject with `claude_artifact_folder_id`, a tagged ID of the form "cfld_...". On a creation record, `parent_claude_artifact_folder_id` is the folder the new one was created directly inside. Make that column nullable, because the field is absent for a folder created in no other folder. A move record covers a folder going into, out of or between other folders, by its owner or by someone else, shared or not. A per-artifact history will not show these moves, because the artifacts and folders inside move along and are not recorded separately.

**Keyed by artifact.** `claude_artifact_external_sharing_permission_updated` carries `claude_artifact_id` and an `action` of `allowed`, `revoked` or `unspecified`. It records an organization admin permitting one artifact to be shared outside the organization by link while the organization-wide external sharing setting was off, or revoking that permission. Store it per artifact, not as an organization setting.

`claude_artifact_invite_accepted` also carries `claude_artifact_id`, along with `claude_artifact_invite_id` for the invitation and `invitee_email`. It is written in the artifact owner's organization once someone from outside has signed in with a verified account and accepted, and that person can then open the artifact. Key the person on `invitee_user_id`, the field that identifies who accepted. The email is a weaker key: when the accepting account has a different address, it is a placeholder ending in `@accepted-by-link.invalid`, and the `claude_artifact_invite_created` record with the same invitation ID has the address.